Web access for a Claude Managed Agents agent (beta header `managed-agents-2026-04-01`) is not one switch. It is split across two tools that are configured independently, and each should be on only if the described job calls for the web. An open-ended or general-purpose assistant does not meet that bar. The two settings live in the `configs` array of the `agent_toolset_20260401` entry: `{ "name": "web_fetch", "enabled": false }` turns off `web_fetch`, and `{ "name": "web_search", "enabled": false }` turns off `web_search`. Writing `"enabled": true` in one of them switches on that tool.